**Q: What are our options for getting a whole company onto Claude Code? We haven't picked a billing or login setup yet.**

A team or organization can configure Claude Code access in six ways:

1. Claude for Teams or Claude for Enterprise, which is the recommended choice for most teams
2. The Claude Console, for organizations that prefer API-based billing
3. The Claude apps gateway, a self-hosted gateway that signs developers in with your identity provider and routes inference to a cloud provider you configure
4. Amazon Bedrock
5. Google Cloud's Agent Platform
6. Microsoft Foundry

If nothing about your company points to the Console, a gateway, or one of the three cloud providers, start with Claude for Teams or Enterprise. Those plans give members both Claude Code and Claude on the web.